**Fewer tasks, but always the current setup alongside**

When eval runs on the Claude API cost more than a team can spend, removing the current setup from each comparison is not an allowed saving; using a smaller slice of tasks is. An earlier move helps too: begin with a change that lowers the price of every subsequent run. Caching is that change where input tokens make up most of a run's cost. Together these rules keep the side-by-side baseline in a small-budget measured latency search, the staged weighing of many speed changes.